"What are the actual steps?" asks the engineer behind a real-estate listing generator. Brokerages use his product, and he wants Anthropic to know which brokerage each Claude API call was made for.

Claude Platform handles this with user profiles, one for each end customer. The work belongs in the code that serves those customers:

1. Call `POST /v1/user_profiles` once for each brokerage.
2. Keep the opaque ID in the response, which starts with `uprof_`.
3. Send that ID on every request made for that brokerage.
4. Check that the brokerage's requests really carry it.

One condition changes the setup. If he used Claude through a cloud platform, that platform would determine which organization holds the user profiles and how their IDs are sent, so he would read the cloud platform guidance before creating his first user profile.